# Design note: a workspace for building a web app in Claude Code Desktop

**Context.** Claude Code Desktop is the **Code** tab of the Claude desktop app. This note proposes a working setup for a developer who is changing a web app's front end and its API on the same day.

**Layout.** The app has chat, diff, terminal, file, and browser panes, and dragging them produces any arrangement. Our proposal puts chat beside the browser, with the terminal below. The shortcut ``Ctrl+` `` opens the terminal for running commands next to the session, and clicking a file path opens that file.

**Live preview.** Running the dev server in the desktop app opens the app in the Browser pane. Claude can view the running app there, test endpoints, inspect logs, and iterate on what it sees. The same pane can open external sites as well.

**Two tasks at once.** The front-end change and the API change each get their own session. Parallel sessions open from the sidebar and let you work on multiple tasks at the same time. Each can optionally run in its own Git worktree, a separate working directory for the same repository. We propose using worktrees here, though they are a choice and not a requirement.

**Visibility.** To follow what a given session has in flight, open the tasks pane. It shows the subagents and background commands that the session is running.